# Worked example: looking up one File on the Claude API with curl

Suppose an application log mentions the ID `file_011CNha8iCJcU1wXNR6q4V8w`, and you want to know what that File is. The Claude API's Get File Metadata endpoint answers this. Its only path parameter, the string `file_id`, identifies the File and forms the last segment of the URL.

Store the ID in a shell variable, make sure `ANTHROPIC_API_KEY` holds your API key, and send the request to `api.anthropic.com`:

```bash
FILE_ID=file_011CNha8iCJcU1wXNR6q4V8w

curl https://api.anthropic.com/v1/files/$FILE_ID \
    -H 'anthropic-version: 2026-10-21' \
    -H "Authorization: Bearer $ANTHROPIC_API_KEY"
```

The key travels as a bearer token in the `Authorization` header, and the `anthropic-version` header is set to `2026-10-21`. With HTTP status 200, the body is a `FileMetadata` object such as this one:

```json
{
  "id": "file_011CNha8iCJcU1wXNR6q4V8w",
  "created_at": "2025-04-15T18:37:24.100435Z",
  "filename": "document.pdf",
  "mime_type": "application/pdf",
  "size_bytes": 102400,
  "type": "file",
  "downloadable": false,
  "expires_at": "2025-05-15T18:37:24.100435Z"
}
```

Reading the sample field by field, `id` holds the File's ID. The File is named `document.pdf`, its `mime_type` is `application/pdf`, and `size_bytes` puts it at 102400 bytes. The `type` field has the value `"file"`, and `downloadable` is `false`. Two timestamps complete the object: `created_at` falls on April 15, 2025, and `expires_at` falls on May 15, 2025, at the same time of day.

These values belong to the sample File. To inspect a File of your own, change `FILE_ID` and run the same command; the rest of the request to `api.anthropic.com` stays as written.